**What is this Mend AppSec MCP thing in the Claude marketplace?**

Mend AppSec MCP is a Claude marketplace listing that brings Mend.io's application security (AppSec) intelligence directly into Claude. It has two audiences. Developers use it to secure software while they build it, and security teams use it to understand risk across the organization and act on it. The listing's tagline sums up the goal: "Secure code as it's created, resolve risk faster, and make better AppSec decisions with the Mend AppSec MCP." The listing has an "Add to Claude" link.